Anthropic's page for the Claude Team plan for scientists describes Claude, without naming a model version, as generating and testing hypotheses, writing code and running analyses on researchers' data. It says that Claude scales compute from a laptop to hundreds of GPUs on demand. The page further claims that Claude cites its sources, shows the math behind results, and pushes back when the evidence doesn't support a claim. On ownership, it tells research groups: "Your research data stays yours."